**Teammates sometimes edit things directly that we manage with the Anthropic Terraform provider. How do I notice when that happens?**

Changes made outside Terraform are called drift, and you catch them with scheduled plans. Run two commands on the same schedule:

```bash
terraform plan
terraform plan -refresh-only
```

The regular `terraform plan` is the basic drift check for resources that the Anthropic Terraform provider manages. Keep the `-refresh-only` run alongside it, because that command shows a federation rule that someone enabled in another workspace. It shows that change only if nobody has run `terraform apply` since the change was made.